One Haiku model, one Sonnet model, one Fable model and four Opus models can have their Messages API requests prioritized over other traffic on the Claude API. By name, they are Claude Haiku 4.5, Claude Sonnet 4.6, Claude Fable 5, and Claude Opus 4.5, 4.6, 4.7 and 4.8. The feature that these seven support is service tiers, a legacy feature limited to select models. Its prioritized level, Priority Tier, is open only to organizations that already hold a commitment, since new ones are not sold.